**What the set endpoint leaves alone**

The job of `POST /v1/organizations/spend_limits` ends at writing the per-user override, which is the cap for one Claude Enterprise member. This Spend Limits API endpoint never changes a spend limit increase request, meaning a member's request for a higher cap. If the member has such a request pending when the override is written, it is still pending afterward. Resolving it takes a call to the approve or deny endpoint under `/v1/organizations/spend_limit_increase_requests`.